To make a Minecraft bot say "hello world" from the command line, a JSON action is posted to the local API with the content type set:

```bash
curl -s -XPOST localhost:8088/action -H 'content-type: application/json' -d '{"name":"chat","args":{"text":"hello world"}}'
```

Peeking at the bot's current state needs only a GET request piped through `jq`: `curl -s localhost:8088/state | jq .`. These two calls are the fourth and fifth of the five commands that take the Agent Battle bot server (anthropics/cwc-workshops) from clone to moving bot.